The third argument to a hook callback in the Python Agent SDK (`claude-agent-sdk`) is a small typed dictionary. Its only key is `signal`, whose value can be anything or `None` and which is set aside for abort signal support in the future. The dictionary's type, a `TypedDict`, is called `HookContext`.

```python
async def my_hook(
    input: HookInput, tool_use_id: str | None, context: HookContext
) -> HookJSONOutput:
    signal = context["signal"]  # Any | None
    ...
```